**`COMPOSE_FILE` for stacks with extra files**

`COMPOSE_FILE` is the variable to export in your Compose terminal when a self-hosted Claude Managed Agents stack uses extra Compose files. It must name all of them, which includes `docker-compose.yml` and, if you have one, `docker-compose.override.yml`.

```bash
export COMPOSE_FILE=docker-compose.yml:docker-compose.egress.yml
```

A second variable, `COMPOSE_PROJECT_NAME`, holds the project name and is exported when the stack has a custom one.